SEP-1686, the Tasks proposal for the Model Context Protocol (MCP) created on 2025-10-20, recorded a pitfall of hand-rolled tool splitting, in which one long job is exposed as a `create` tool plus a `get` tool. One team working on Amazon's code migration tools had to debug a model (the proposal did not identify which) that hallucinated job names whenever it had not listed them first. The proposal added that confirming the absence of this problem across many tools in a large toolset is time-consuming and error-prone.